A senior partner is covering a colleague's meeting and has two minutes to read. He wants the overall picture at the top of the page and wants to know whether that picture is complete.

In a brief from the estate-and-tax-brief skill, part of Anthropic's Claude for Financial Advisors plugin, the Executive Summary serves him. It runs two or three plain-English sentences on the household's overall estate-funding picture. It is written from what the brief actually holds, so if a connected system never answered, the summary says so and does not describe a picture it couldn't see.

The skill also limits what can precede it. Only three things may: the brief's title, a prepared-on or confidentiality line, and the standing not-legal-advice note, which goes directly above the summary because it frames everything beneath it. No content section may come earlier.